**New admin here. Where in the Enterprise Admin Console do I enable decks and designs for Claude Desktop on 3P? I can't find a Slides switch.**

The **Design** and **Slides** switches appear only after you turn on **Artifacts**. For Claude Desktop on third-party (3P), follow these steps in the Enterprise Admin Console:

1. Go to **Organization settings > Desktop 3P > Capabilities**.
2. Turn on the **Artifacts** switch.
3. Turn on **Design**, **Slides**, or both, under it.
4. Click **Save changes**.

A group's permission policy has the same switches, and for that group its settings override the organization's settings. If one group gets different results from everyone else, look at its policy. Both features require Claude Desktop 4.16336.0 or later.